Vital Care Finder is a Claude marketplace plugin for finding US doctors, and it lets users compare nearby providers on seven points. These are distance, ratings, areas of clinical focus, insurance match, relative cost indicators, experience, and location details. Cost appears as relative indicators, and insurance appears as a match between the provider and the carrier or plan that the user entered.